The Claude Code Action security review example asks Claude for a comprehensive security review that opens with a part headed "OWASP Top 10 Analysis". Ten categories are listed: SQL injection, cross-site scripting (XSS), broken authentication, sensitive data exposure, XML External Entities (XXE), broken access control, security misconfiguration, cross-site request forgery (CSRF), components with known vulnerabilities, and insufficient logging and monitoring.

```text
## OWASP Top 10 Analysis
- SQL Injection vulnerabilities
- Cross-Site Scripting (XSS)
- Broken Authentication
- Sensitive Data Exposure
- XML External Entities (XXE)
- Broken Access Control
- Security Misconfiguration
- Cross-Site Request Forgery (CSRF)
- Using Components with Known Vulnerabilities
- Insufficient Logging & Monitoring
```